A staff accountant at a clinic network has checked each figure in Claude's draft commentary against the budget-vs-actuals export, and everything ties out. His controller must look it over before a staff meeting. Their old habit was for her to mark up a printout and for him to retype her changes.

Claude Docs removes the retyping. Once the figures match the export, he clicks Share on the doc and gives the controller edit access. She then has two ways to change the text. She can rewrite a line herself, or she can leave a comment for Claude with "Send to Claude" checked, which asks Claude to make the change. The order matters: he shares the doc for review only after confirming that its numbers agree with the export.